**Q: Can I ask Claude about Adspirer's plans or usage quota, or does the plugin only answer questions about my ad data?**

You can ask about the product too. The Adspirer Marketing Analytics plugin includes a skill called `adspirer-analytics-product-help`, which answers questions about Adspirer Marketing Analytics itself. Its topics include supported platforms, pricing, plans, usage quota, connections and troubleshooting. The skill's description says that its answers come from current documentation. This sets it apart from the plugin's other five skills, which deal with ad reporting, attribution, conversion tracking, wasted spend and competitor research.